**Q: I figured the Workspace retention toggle controls everything we store with Claude, including batches and uploaded files. Is that right?**

Not quite. In a Claude API organization that uses zero data retention (ZDR), the Workspace data retention setting in the Claude Console covers API requests and responses from that Workspace.

Features that need to store data in order to work fall outside it. Examples are the Batch API, the Files API, and Claude Managed Agents sessions. Switching a Workspace between zero data retention and 30-day retention therefore doesn't govern the data that those features store. If you use any of them, check separately which features are eligible for ZDR.